Searching millions of documents calls for speed, which is what embedding search and BM25 are built to provide in a retrieval augmented generation (RAG) system. Once they have reduced the corpus to a limited set of candidates, a slower and more accurate model can examine that set in greater depth. The Claude Cookbook's contextual retrieval guide from September 13, 2024 gives this division of labor as the reason that reranking, the second scoring pass, improves retrieval.